**Q: Is it safe to grab the first tool call from Claude's response and ignore the rest? I thought there was only ever one.**

No. With the Claude Messages API, parallel tool use is on unless you set `disable_parallel_tool_use`, so one assistant turn can hold several `tool_use` blocks, each of which is a request to run one of your tools. Filter the whole reply by block type instead. The Claude Cookbook notebook "Encouraging parallel tool calls with a batch tool" (published March 5, 2025) does it this way with the Anthropic Python SDK:

```python
tool_calls = [block for block in response.content if block.type == "tool_use"]
```

The list works whether the turn holds one call or several. In that notebook's recorded run, `claude-sonnet-5-5` requested both `get_weather` and `get_time` in the same turn, so taking only the first block would have missed a call.